**Comparison: three kinds of request that the SuperLawyer MCP server handles**

The Claude marketplace listing for SuperLawyer, a plugin for Korean law, describes three functions of the SuperLawyer MCP server. They differ in the material that they draw on and in what the user gets back.

| Function | Material involved | What the user gets |
|---|---|---|
| Legal questions | Korean statutes and case law | Answers with cited sources |
| Document analysis | Documents in the user's case knowledge bases | Analysis over those documents |
| Case browsing | The user's workspace | A list of cases to choose from |

A legal question concerns the law itself. By the listing's account, an answer can cover the applicable provisions and how they are interpreted, Supreme Court and lower court precedents that resemble the matter, and arguments that counter an opposing claim. The server cites its sources for these answers.

Document analysis concerns the user's own files. A case knowledge base holds the documents for a case, and the listing mentions briefs, case records and documentary evidence as examples of what can be analyzed.

Case browsing is a selection step. The server lists the cases in the workspace so that the user can pick the one to ask about.

Three tools appear in the SuperLawyer listing: `list_matters`, `ask_with_matter` and `ask_superlawyer`. Law&Company built the plugin, and using it in a Claude conversation requires a SuperLawyer account.